**An all-day editing session that keeps going**

A technical writer is revising an equipment manual with Claude, chapter after chapter. Worried that the chat will grow too long to continue, she stops every hour, writes her own recap, and pastes it into a fresh chat.

Claude for Word, the add-in for Pro, Max, Team, and Enterprise plans, manages long sessions itself through auto-compaction. Longer conversations are automatically compacted into new conversations to avoid running out of context, the amount of material a conversation can hold. This is what lets a single conversation span an entire workflow.

Since compaction happens automatically, she can drop the hourly recaps and keep working through the manual. Her session is still tied to her existing Claude account and remains subject to the same usage limits.